**Q: I'm new to the Zoom Video SDK for Windows. What are my options for getting someone's video on screen, and which should I pick?**

Two rendering approaches exist. The first is the Canvas API, `IZoomVideoSDKCanvas::subscribeWithView(HWND)`, where you pass the handle of your window. The Windows reference in the partner-built Zoom plugin (anthropics/knowledge-work-plugins) marks it as recommended and suggests it for standard apps and best quality. The second is the Raw Data Pipe, `IZoomVideoSDKRawDataPipe::subscribe(delegate)`, which that reference labels advanced and suggests for custom processing, effects and recording.

If your app only needs to display participants, start with the Canvas API. Choose the Raw Data Pipe when you need the frames themselves, for example to apply an effect or to record them.